**Q: I built my first MCP server and want it listed in the official MCP Registry. Can I just upload it under whatever name I like?**

No. You have to authenticate before you publish to the official MCP Registry, and the way you authenticate decides which names you can use. The `name` you give the server in `server.json` starts with a namespace, the prefix before the slash, and that prefix must match your authentication method. GitHub-based authentication goes with names like `io.github.alice/weather-server`. Domain-based authentication goes with names built from your domain in reverse-DNS form, like `io.modelcontextprotocol/everything`. Pick the method first, then name the server to fit it.

The MCP Registry is also currently in preview, so breaking changes or data resets may occur before general availability.